A ceramics studio manager is planning the top of her homepage. Her first sketch puts a large count of students taught up front, with smaller figures beneath and a colorful gradient.

The frontend-design skill in Anthropic's claude-plugins-official repository has a view on that area, which it calls the hero: the first thing viewers of a web design see. It calls a big number with a small label, supporting stats and a gradient accent "the default treatment," to be used only if it is truly the best option.

Its instruction to Claude is to open with the most characteristic thing in the subject's world, in whatever form is most appropriate. That could be a headline, an image, an animation, a live demo, an interactive moment or another treatment. For the studio, the choice begins with asking what is most characteristic of its work.